# Decision guide: resumption errors in the Claude API beta Messages API

A request to the beta Messages API that continues a paused response can meet five resumption errors. They refer to `resumption.token`, the token taken from the paused response, and to the blocks that the caller appended. Start from the HTTP status, then read the `error_code`.

**If the status is 529,** the code is `resumption_token_check_unavailable`. A temporary problem keeps the server from checking the token. Send the same request again, because the token remains usable.

**If the status is 400,** one of four codes applies.

- `resumption_token_invalid`: the token is malformed, or Anthropic did not issue it. Send the paused response's token with no changes.
- `resumption_token_required`: `resumption` is enabled, and only a token can continue this response. Send the token from the paused response. When that response has no token, either start a new turn or disable `resumption`.
- `resumption_request_changed`: a field that must be kept differs from the paused request, or the appended blocks are not the complete blocks returned before the pause. Read the error message, which names the first field that differs, then send the same value or the complete blocks.
- `resumption_token_unusable`: the request could not continue from the token. To start a new turn, remove the token along with the appended blocks. On a Thread, create a new Thread instead.

Each error has a `details` object that repeats its `error_code`.